**Q: I manage a sales team that works in Nooks, and I just noticed it has a plugin for Claude. My guess is that it only gives general selling tips and doesn't know anything about our actual deals. Is that right?**

No, the listing says the opposite. The Nooks plugin page in the Claude marketplace reads: "Ask about your deals, calls and pipeline in Claude, grounded in your Nooks data." According to that description, you put your questions to Claude and the answers are based on your own data in Nooks. The listing names three subjects you can ask about: deals, calls and pipeline. A question about one of your deals or a recent call, asked inside Claude, is the kind of use it describes.